Ocean Depths has two accent colors in the four-color palette that Anthropic's theme-factory skill defines for it. Teal, hex code `#2d8b8b`, is the accent for highlights and emphasis. Seafoam, hex code `#a8dadc`, is the secondary accent, meant for lighter elements. Both roles are stated in the theme's file in the anthropics/skills GitHub repository, alongside Deep Navy as the primary background and Cream for text and light backgrounds.